**Old conversations, new tool description, no by-value beta**

A release rewords a tool while Claude API conversations with preserved thinking are still open, and `inline-tools-2026-09-15` is not available. Editing the definition in place would invalidate earlier thinking. The recommended course lets each open conversation keep replaying its original tool text, which is outdated but passes the check; this is freezing the tool text. A stricter append-only alternative, using the `mid-conversation-tool-changes-2026-07-01` beta, gives the revised tool another name, declared with `defer_loading: true`, introduces it through `tool_addition`, and retires the previous name through `tool_removal`.